The Claude Console wizard for GitHub Actions creates the Anthropic resources that Workload Identity Federation needs so that workflows can authenticate to the Claude API. To reach it, open the Workload identity page at `platform.claude.com/keys/workload-identity`, click **Connect workload**, and select the **GitHub Actions** tile. It walks you through registering the issuer, creating a service account and creating a federation rule. As an alternative, you can send the same issuer and rule values to the Admin API.